**Q: What changes for `/people-report` in Anthropic's human-resources plugin once I hook up our HR system or team messaging tool?**

The people-report skill, in Anthropic's knowledge-work-plugins repository, gives Claude a separate instruction for each kind of connector. If an HRIS (human resources information system) is connected, written as the placeholder `~~HRIS`, the skill tells Claude to pull live employee data, namely headcount, tenure, department, and level, and to generate reports without needing a CSV upload. If a chat tool is connected, written as `~~chat`, the skill tells Claude to offer to share the report summary in a relevant channel. The chat instruction is to make an offer and concerns the summary of the report.